Managing change, upskilling people in AI, and driving adoption across diverse teams are organizational tasks in a retail AI transformation. Pilot design is a related task, since a pilot can be structured to show value fast and build the organization's capability as it goes. Instruction in structuring such pilots, along with approaches to the three organizational tasks that Anthropic describes as proven, is promised in the foreword of "The enterprise AI transformation guide for retail."